"Get me the latest version of that page" is the kind of user request that justifies skipping cached content in a Claude API application. The server-side web fetch tool has a fetch cache, and bypassing it is appropriate only for an explicit request for fresh content or for a page that changes quickly. To bypass it, use tool version `web_fetch_20260309` or later, the versions that accept the setting, and specify `use_cache: false`.